A cardiology researcher has an idea for a study of a new heart monitor. Before she drafts anything, she wants to know how others have run comparable studies and what the regulator has already said.

The Clinical Trial Protocol skill, a Claude Code skill in Anthropic's GitHub repository anthropics/healthcare, puts that work first. Step 1, defined in the file `references/01-research-protocols.md`, is titled "Research Similar Clinical Protocols and Evidence". Its purpose is to research three kinds of material: similar clinical trials, FDA guidance documents and published protocols. The findings inform the development of the clinical protocol.

The skill's README adds a warning that applies to her result: generated protocols are preliminary and do not constitute official FDA or IRB determination or approval.